**Questions and Answers: The Datadog Connector on Claude's Marketplace**

*What is the connector for?*
The Datadog listing at claude.com describes it as a way to debug and resolve issues with Datadog telemetry. Users work from inside Claude, in natural language, and the listing names three things they can do with their telemetry: analyze it, investigate it and act on it.

*Is it limited to one-off questions?*
No. The listing also says: "Run agentic loops to ensure you continue to maintain good observability and service management posture." That claim comes from the listing, which does not describe how such loops are set up.

*Which tool names point to making or changing something in Datadog?*
Two notebook tools do: `create_datadog_notebook` and `edit_datadog_notebook`. They belong to a set of four notebook tools, and the other two are `get_datadog_notebook` and `search_datadog_notebooks`.

*Does the connector cover RUM events?*
Yes. RUM events have two tools of their own, `search_datadog_rum_events` and `aggregate_rum_events`. One name begins with "search" and the other with "aggregate".

*Is there a tool for feedback?*
The list ends with `submit_mcp_feedback`. The listing gives the name without further description.

*Do all of these names include "datadog"?*
Not all. The four notebook tools and `search_datadog_rum_events` contain the word, while `aggregate_rum_events` and `submit_mcp_feedback` do not.